**The cancelled September 2026 price increase**

A rise to $3 / $15 USD per million tokens (MTok), once planned for September 1, 2026, was called off. Cost estimates that assumed the higher rate should use $2 / $10 USD per MTok instead, since that introductory rate became standard on August 10, 2026. The model concerned is Claude Sonnet 5.